**Server obligations of a no-expiry grant**

A no-expiry grant (`refreshBefore: null`) puts specific duties on the server in the MCP Events Extension proposal (SEP-3415, 2026-10-05). The client isn't expected ever to refresh or unsubscribe, so the server MUST persist the webhook subscription across restarts. A client that never refreshes would never detect one that was silently dropped. TTL expiry also stops collecting orphans and dead endpoints. The server MAY drop the subscription after sustained delivery failure over a window it defines, and it SHOULD attempt a `terminated` envelope when doing so.